**I dusted off an old Ruby agent that passes `compaction_control:` to the tool runner. I assumed it still worked. What should it look like now?**

It hasn't worked since v1.74.0 of the Claude Ruby SDK, where passing `compaction_control:` began raising an `ArgumentError`. The Ruby SDK for API version `2026-10-21` drops the option entirely. Switch to server-side compaction, a beta in which the Claude API summarizes the conversation without a separate client request:

```ruby
# Before
runner = client.beta.messages.tool_runner(
  # ...
  compaction_control: {enabled: true, context_token_threshold: 100_000}
)

# After
runner = client.beta.messages.tool_runner(
  # ...
  betas: ["compact-2026-01-12"],
  context_management: {
    edits: [{type: :compact_20260112, trigger: {type: :input_tokens, value: 100_000}}]
  }
)
```

Your other runner arguments go where the `# ...` comment is. The number that used to be `context_token_threshold` now sits in the trigger's `value`.